**Can I simply drop every delta marked `replayed: true`? That seems like the easy fix for duplicates.**

Dropping them everywhere goes too far. In a stream from the Resumable Messages beta on the Claude API (header `resumption-2026-10-08`), treat display and block building as two separate jobs.

For display, skip a delta that has `replayed: true` only when that output is already on screen. If you never showed it, the condition for skipping isn't met.

For the content block you assemble in memory, use every delta, replayed or not. So a stream handler should append each delta to the block first, and then decide separately whether to render it.